**Quarterly checklist for the owner of a high-volume Claude API agent**

Agents gain tools and take on longer tasks over time. These checks show whether the tool context setup still fits.

☐ **Prompt caching is on for tool definitions.** Prompt caching lets later requests reuse a cached prefix at lower cost. For a high-volume agent it belongs in the first release. A cache write costs 25 percent more than base input pricing, and the second request that hits the cache recovers that markup.

☐ **The tool count has been reviewed.** Tool search keeps definitions out of context until Claude requests them. Add it when the agent reaches 10 or more tools, or earlier if baseline context usage has become noticeable. The best fit is a toolset in which most tools aren't needed every turn.

☐ **Conversation length has been reviewed.** Context editing removes old `tool_result` blocks from the history. Its trigger is individual conversations running long enough that results from early turns no longer matter.

☐ **Transcripts were scanned for call chains.** Repetitive runs of small tool calls that could execute as one batch are a reason to consider programmatic tool calling, in which Claude writes a single script for Anthropic's code execution sandbox.

☐ **No feature was ruled out only because another is enabled.** The four approaches can be used together, since each solves a different part of the problem. One long-running agent might use tool search to load fewer definitions, prompt caching to spread the cost of those still loaded, and context editing to trim stale results as the conversation grows.